**Files and repositories that stay put**

Files and repositories don't leave the customer's perimeter, and the customer's network policies, audit logging and security tooling are already set up within it. Anthropic gives these points as a benefit of running an agent's tools in an environment the customer controls. The Claude Managed Agents feature in question is the self-hosted sandbox, which was announced in public beta on May 19, 2026.